**Why are the AI's answers about my research so bland and general?**

The usual cause is missing context. As the Claude Academy course AI Fluency for Scientists (beta) explains, AIs tend to give generic answers unless they have context about your work. Useful context includes your research, your methods and your goals. The course's part titled "Give AI the context and goals it needs" shows what an AI needs to know to be helpful and how to make that context persist between sessions. Its intended result is an AI that already knows your research, methods and goals, plus five experiments to try with it.